# Troubleshooting: a local MCP server misbehaves after a Claude Desktop on 3P import

**Applies to:** Claude Desktop on third-party (3P), after a user imports an export file that includes local MCP servers.

**The server doesn't work.** Two causes come from the export itself. First, the program that the server runs doesn't move, and the server's command keeps the old device's paths. Install the program at the same path, or change the path in the config file. Second, the export leaves the values of the server's environment variables empty, and a server might not work until you enter them.

**The server runs without a limit you set.** If the limit lived in an environment variable, its value is now empty. The values are in the same config file on the old device, so take them from there.

**A tool you blocked is no longer blocked.** Blocks don't carry over to the new device. Go to **Plugins > Your plugins > Show all**, select the server, and block the tool again on the **Permissions** tab.

**Editing the config file to enter values or change paths:**

1. Find the file through **Settings > Developer** and **Edit config**. If Settings has no **Developer** page, go to **Settings > Desktop app**, click **Manage** next to **Extensions**, and click **Edit config** under **Local MCP servers**.
2. Quit Claude Desktop.
3. Make the changes in a text editor and save the file.
4. Open Claude Desktop again.

**Your edits disappeared.** Claude Desktop can overwrite changes made while it's open. Quit the app and edit the file again.